Samuel runs developer tooling for a logistics company. His group has built its own Claude Code skills, agents and hooks, and he distributes them through a wiki page with manual setup steps. New hires skip steps, so no two machines match.

An internal plugin marketplace is the better fit. Claude Code plugins bundle LSPs, MCPs, skills, agents and custom hooks, and they can be installed from the official Anthropic plugin marketplace or from an internal marketplace that an organization stands up for itself.

Samuel stands up the internal marketplace for his company and then checks the marketplace reference into `settings.json`. With that reference in place, the marketplace is auto-added for every developer, so adding it is no longer a manual step on the wiki page. Developers run `/plugin` in Claude Code to get started with plugins.